**Q: How is a request priced if two different Claude models end up touching it through server-side fallback? Blended rate? Feature fee?**

Neither. Server-side fallback, a beta feature (header `server-side-fallback-2026-07-01`) that has the Claude API retry a refused request on another model, adds no charge of its own. Pricing works per attempt: an attempt is one model's try at the request, and it is billed at the model prices of whichever model ran it. Suppose `claude-fable-5` tries first and another model then answers. The answering attempt costs that other model's rates, and the first attempt, if it is billable at all, costs `claude-fable-5` rates. Whether a declined attempt is billed depends on when it declined and, if it declined before any output, on its category.